**Scenario: changing inference providers on the Docker Compose stack of self-hosted Claude Managed Agents**

A team has been running with the `bedrock` provider and is moving to another one, whose credential is a JSON key file. The work divides into clearing out the old settings, delivering the new credential, and confirming the result.

*Clearing out.* Some settings carry a label such as "`bedrock` only". Such a setting works with just that provider, store, or secret manager, and a server that finds it set while a different one is in use doesn't start. The team removes each `bedrock` only setting as part of the switch.

*Delivering the file.* The key goes beside `docker-compose.yml`, and this line joins the `x-server-mounts` list in that file:

```yaml
- ./gcp-key.json:/etc/cma-server/gcp-key.json:ro
```

Inside the container, the key is at `/etc/cma-server/gcp-key.json`, the path after the first colon. That path is what the team supplies, either as a variable's value in `.env` or as the value of the setting that names the file.

*Delivering a variable.* The server container receives only the variables named under `environment:` for the `cma-server` service. The team therefore adds the name there, sets the value in `.env`, and runs `docker compose up -d`, because a restart doesn't reread `.env`. They resist moving ordinary settings into variables along the way. Unless Anthropic's documentation says to do so, a variable for a setting that belongs in the settings file is risky: when the file depends on that setting, `docker compose up` can fail and leave the server down.

*Confirming.* The startup log lists the settings that were set and most defaults, each tagged with its origin, as in `server.addr=0.0.0.0:8400 (file)`. Secret values are printed as `***`.